The `401` status code is what starts OAuth sign-in when Claude connects to a remote MCP server. Claude's OAuth client requires it, and this is one of the places where Claude is stricter or more specific than the MCP authorization specification. A `WWW-Authenticate` header doesn't do the job alone: when that header arrives on a `200` response, Claude ignores it. The rule holds in claude.ai, Claude Desktop, Claude mobile, Claude Code, and Cowork.